After reading the first 20 Claude Code usage records with `?starting_at=2025-09-08&limit=20`, a client gets further records by passing back the token that the response supplied, while repeating the date:

```bash
curl "https://api.anthropic.com/v1/organizations/usage_report/claude_code?\
starting_at=2025-09-08&\
page=page_MjAyNS0wNS0xNFQwMDowMDowMFo=" \
  -H "anthropic-version: 2026-10-21" \
  -H "x-api-key: $ANTHROPIC_ADMIN_KEY"
```

The value given to `page` is an opaque cursor, not a page number. This is the stable, cursor-based pagination that the Claude Code Analytics API uses for large datasets.